On his first week of support duty, a junior engineer opens a sandbox's network log and is alarmed twice: requests to Anthropic look unencrypted, and some connections to Anthropic are marked denied. The log is NVIDIA OpenShell's, from the Claude Managed Agents demo in anthropics/claude-quickstarts.

```
NET:OPEN [INFO] ALLOWED /usr/local/bin/ant(0) -> api.anthropic.com:443 [policy:claude_managed_agents engine:opa]
HTTP:POST [INFO] ALLOWED POST http://api.anthropic.com:443/v1/environments/env_.../work/sesn_.../heartbeat [policy:claude_managed_agents engine:l7]
```

`NET:OPEN` is the decision on a connection: which program, host, and port. `HTTP:` is the decision on one request inside an allowed connection. OpenShell prints `http://` for a request it has decrypted, and the connection to Anthropic is still TLS.

His second alarm has a plain cause too. The `DENIED api.anthropic.com:443 [reason:L7 tunnel closed ... because policy changed ...]` lines that appear ten seconds after each sandbox start come from OpenShell's settings reload. They are not refused requests.